A fund operations lead reaches the end of a quarter with a mixed to-do list: see who hasn't sent in their numbers, put together a table of the portfolio, and hand finance a spreadsheet that can be refreshed. He wonders whether a single connection to Claude could cover those jobs.

According to its Claude marketplace listing, the Lumonic plugin covers each of them. The listing says it can be used to identify missing submissions and summarize reporting status, which handles the first item. It can build portfolio tables for the second and generate refreshable Excel formulas for the third. The listing names three further uses: discovering entities, fields, dimensions, and metrics; validating LX expressions; and inspecting source context or traceback links. All of this works on Lumonic's portfolio monitoring and reporting data, limited to the workspaces and data available to the authenticated user.